**Q: I'd like my own backend to handle weather lookups for a Claude Managed Agents agent. What does the definition look like, and can I just call it `web_search` or `mcp__weather`?**

You want a custom tool, which your application runs instead of Anthropic. Neither name will work: a custom tool's name can't start with `mcp__` or `ant__` or match a built-in agent tool's name such as `web_search`, and the request fails with a 400. Pick another name and add an entry to `tools` with `"type": "custom"`, `name`, `description`, a JSON Schema `input_schema` and a `permission_policy`:

```json
{
  "type": "custom",
  "name": "get_weather",
  "description": "Fetch current weather for a city.",
  "input_schema": {
    "type": "object",
    "properties": {
      "city": { "type": "string", "description": "City name" }
    },
    "required": ["city"]
  },
  "permission_policy": { "type": "auto" }
}
```